Answering "who made these Claude requests?" with the beta Usage and Cost Analytics API means grouping by identity. Each row then holds an object with a `type` field that distinguishes users, service accounts, federated cloud identities (AWS or Google Cloud principals), and API keys, the last used when no other identity stands behind the request. Unattributable usage gets `null` in that place. The dimension is named `actor`, requested like this in the Python SDK:

```python
rows = client.beta.organization.analytics.usage.list(
    starting_at="2026-09-01T00:00:00Z",
    ending_at="2026-10-01T00:00:00Z",
    group_by=["actor"],
)
```